More than one settings level can contribute text to Claude's instructions in a Claude Tag Slack channel, and the pieces are joined starting from the broadest level. The Anthropic Terraform provider therefore reports their origin as a list kept in that same order, with no entries if nothing contributes. That list is `sources.instructions`, a read-only attribute of the `anthropic_beta_claude_tag_slack_channel` resource.